A leading `www.` doesn't count as part of a domain in Sign in with Claude (beta). An OAuth app takes its domain from its homepage, so a homepage at `https://www.example.com` gives the app the domain `example.com`. After you prove that domain, the proof covers its subdomains and the domain stays proven. The hostname is a separate matter: adding or removing `www.` on a live app's homepage is a hostname change, which limits sign-in to test users until Anthropic approves it.